**Early returns in `ActionsManager.executeAction()`**

`executeAction()` in the email-agent demo's TypeScript `ActionsManager` (anthropics/claude-agent-sdk-demos, Actions Specification v2) stops early in two cases: when no action instance has the given ID, and when the instance's template is not loaded. Each case returns an `ActionResult` with `success: false`. Both returns come before the logging step, so these failures never appear in the execution log.

```typescript
if (!instance) {
  return {
    success: false,
    message: "Action instance not found"
  };
}

const template = this.templates.get(instance.templateId);

if (!template) {
  return {
    success: false,
    message: `Template "${instance.templateId}" not found`
  };
}
```